The basic `messages.create` call in the Claude API TypeScript SDK is awaited and takes one object with three fields. `model` names the model, here `claude-opus-5-6`. `max_tokens` is set to 16000 in this example. `messages` is an array whose single entry has `role: "user"` and the question as a string in `content`.

```typescript
const response = await client.messages.create({
  model: "claude-opus-5-6",
  max_tokens: 16000,
  messages: [{ role: "user", content: "What is the capital of France?" }],
});
```